The Enterprise Admin Console gives administrators of a Claude Desktop third-party (Desktop 3P) deployment two kinds of oversight. Through usage analytics, it shows how much each user uses Claude Desktop, measured in sessions, tokens, and estimated cost. It also lets the organization keep an audit record of changes that administrators make. Usage analytics is off by default, so the per-user figures appear only after an Owner or Primary Owner turns reporting on.